**A per-page consistency check that never fires**

A C# developer pages through a Usage and Cost Analytics API report by project tag (beta) and compares the timestamp on each page to catch changes midway. The check can't detect them: results may change between pages, but later pages carry a copy of page one's value. The comparison is useful only between separate requests, where a mismatch signals a refresh. The field is `DataRefreshedAt`, next to `Data`, in C# and Go; `dataRefreshedAt` in Java and PHP; and `data_refreshed_at`, next to `data`, in the API response.